# Design note: what stays fixed when a Claude summarizer goes multi-shot

The Claude Cookbook builds its legal summarizer in Python in stages. Comparing the first two stages shows that the improvement comes from the prompt and not from the API parameters.

**The fixed part.** `basic_summarize(text, max_tokens=8192)` and its successor `basic_summarize_multishot(text, max_tokens=8192)` send the same call:

```python
response = client.messages.create(
    model="claude-sonnet-5-5",
    max_tokens=max_tokens,
    system="You are a legal analyst known for highly accurate and detailed summaries of legal documents.",
    messages=[{"role": "user", "content": prompt}],
    stop_sequences=["</summary>"],
)
```

The role belongs to this fixed part. Casting Claude as a legal analyst happens in the `system` parameter, apart from the single user message that holds the document.

**The basic prompt.** It has three pieces in order: "Summarize the following text in bullet points. Focus on the main ideas and key details:", the document text, and "Wrap your entire summary in <summary></summary> tags."

**The multi-shot prompt.** Multi-shot, or few-shot, learning supplies finished examples so that the model can see the kind of result wanted. This version keeps the basic wording, adds "Do not preamble.", and appends 3 documents with their summaries after the line "Use these examples for guidance in summarizing:". The first example is marked up like this, and the other two use the numbers 2 and 3:

```text
<example1>
<original1>
{document1}
</original1>
<summary1>
{sample1}
</summary1>
</example1>
```

The aim is better and more structured output. In the sample run on a sublease agreement, the multi-shot summary opened with a description line and grouped its content under tags such as `<parties involved>`, `<property details>` and `<term and rent>`.